Every night, a retailer's catalog job sends many direct requests to `claude-opus-5-6`. During those hours, its inventory agent returns normal responses but seems to work without the plans it usually gets from that same model. No HTTP 429 shows up in the agent's logs.

The agent uses the advisor tool (Claude Messages API, beta header `advisor-tool-2026-03-01`), in which an executor model consults an advisor model. Advisor calls share the per-model rate limit bucket with direct calls to the advisor model, so the nightly job and the advisor draw on one allowance.

The two kinds of throttling surface in different places. When the advisor is rate-limited, the request still succeeds, and the `advisor_tool_result` block holds the `error_code` `too_many_requests`. When the executor is rate-limited, the entire request fails with HTTP 429. Monitoring therefore has to watch both the HTTP status and the tool results.